Zip's plugin for Claude supports lookups of five kinds of procurement records named together in its Claude Marketplace listing: vendors, agreements, purchase orders, invoices and credit memos. These records are held in Zip, the procurement platform, and Claude reaches them through the user's connected Zip account, using that user's own data and own Zip permissions.